**Decision guide: when does an MCP tunnel leak involve the Anthropic account team?**

Several steps in the leak response for research preview MCP tunnels in Claude Enterprise go through your Anthropic account team. Start here if the tunnel's page says "Use connect tokens for this tunnel" or shows a **Beta token**.

**Could the Beta token be exposed?**
Contact the team. An Owner rotates the token, which disconnects the tunnel clients that use it, and that Owner also reaches out to the account team. Rotation alone leaves the response unfinished.

**Could a Tunnels API key be exposed?**
Contact the team here too. Once an Owner has revoked the active keys, every tunnel's Beta token counts as exposed, even with no evidence that a token itself was copied. Each one is rotated, its clients disconnect, and the account team is told.

**After a possible key exposure, is any tunnel marked "This is a beta tunnel"?**
That tunnel follows the beta tunnel steps, which archive it for good and finish with notifying the account team. When the rotations and any archiving are done, the exposed-key response has one step left: checking each tunnel.

**Does a tunnel that has to be checked run a release before 3.0.0?**
Ask the account team for the check. Until that check, leave every certificate on the tunnel in place and revoke none. Revoking a certificate authority (CA) makes requests fail immediately on any install that still uses it.

A message covering several of these answers might read: "A Tunnels API key could be exposed. We revoked all active keys, rotated our Beta tokens and archived the tunnel marked 'This is a beta tunnel.' One remaining tunnel runs a release before 3.0.0. Please arrange its check; we have revoked no certificates."